# How to Handle Thin Research Results During Demand Triage

Inbound demand letters can cite rules, cases or statutes that need verification. The `/demand-received` skill in the litigation-legal plugin of Anthropic's claude-for-legal repository sets a procedure, named "No silent supplement," for the case where a lookup comes back nearly empty.

1. **Query the configured tool.** This is Westlaw, CourtListener, Trellis, Descrybe or a firm platform.
2. **If few or no results return for an authority, report and stop.** The skill tells Claude not to fill the gap from web search or model knowledge without asking. Its stated reason is that a lawyer decides whether to accept lower-confidence sources, and the skill does not decide for them.
3. **State the count and the tool.** The scripted message begins: "The search returned [N] results from [tool]. Coverage appears thin for [cite / doctrine]."
4. **Offer four choices.** The lawyer can broaden the search query, try a different research tool, search the web, or leave the `[SME VERIFY]` flag in place and stop. Web results are tagged `[web search — verify]` and should be checked against a primary source before anyone relies on them.
5. **Tag every citation by origin.** Research-connector results get `[Westlaw]`, `[CourtListener]`, `[Trellis]`, `[Descrybe]` or the MCP tool name. Web results get `[web search — verify]`, citations recalled from training data get `[model knowledge — verify]`, and citations supplied in the demand itself get `[user provided]`.
6. **Check the `verify` tags first.** According to the skill, those citations carry higher fabrication risk. The tags are never to be stripped or collapsed.